**Q: If I cap a scripted Claude Code run at five dollars, I'm guaranteed never to be billed more than five, correct?**

Not guaranteed. The flag you want is `--max-budget-usd`, available in print mode only:

```bash
claude -p --max-budget-usd 5.00 "query"
```

It stops the run once estimated spend on API calls reaches the amount, and spend from subagents counts toward that total. Two things keep it from being a hard ceiling. Claude Code checks the cap against its client-side cost estimate, which can differ from your bill. Spend can also pass the cap. Leave headroom by setting the value below the most you're willing to pay.